Law school IP clinics, the ABA IP section (US) and regulators' referral services are where a non-lawyer can look for counsel before sending a DMCA counter-notice; the regulators named are the state bar in the US, the SRA/Bar Standards Board in England & Wales, and the Law Society in Scotland/NI/Ireland/Canada/Australia. Anthropic's ip-legal takedown skill (claude-for-legal repository) offers these in counter mode. It also has Claude prepare a one-page brief, ask whether an attorney, solicitor, barrister or other authorised legal professional has reviewed the matter, and state: "This is not the Claude-review layer; this is the step where you need licensed professional judgment."